**Hooking into the end of a Claude Code session**

The end of a session got its own hook in Claude Code on August 19, 2025, with version 1.0.85. A few weeks later, on September 12, 2025, version 1.0.112 let that hook use `systemMessage`, the hook JSON output field that displays warnings and context. The hook that both releases concerned is called SessionEnd.